The Appearance category in Claude Desktop on 3P's managed configuration has nine keys. Seven also work with the Admin Console: `endUserAttribution` (End-user attribution), `deploymentDisplayName` (Deployment display name), `disableConfigDeprecationWarnings` (Hide configuration deprecation warnings), `organizationAnnouncement` (Organization announcement), `banner` (Organization banner), `sessionStatusLine` (Status line) and `disableFeatureDiscovery` (Hide feature announcements). The remaining two, `deploymentDisplaySubtitle` (Deployment display subtitle) and `deploymentLogo` (Deployment logo), carry no Admin Console badge.